To ask for a tool in the Claude Cookbook's embeddings-based search recipe (Python, November 24, 2025), Claude must supply one thing: a string describing in natural language what kind of tool is needed, for example 'currency conversion', 'stock prices' or 'weather information'. That parameter is `query`, the only entry in `"required": ["query"]`. A second, optional number, `top_k`, sets how many tools come back and defaults to 5. Both sit in the `input_schema` of a regular custom tool declared with `"name": "tool_search"`.